**Building a client-side throttle with one bucket per Managed Agents resource. What numbers go in the Files and Skills buckets?**

None of the Managed Agents numbers. The per-organization requests-per-minute (RPM) limits for Claude Managed Agents (beta) cover four resources:

- Agents, Sessions and Vaults: 300 RPM for create operations, 600 RPM for all others.
- Environments: 60 RPM for all operations, with at most 5 concurrent.

The Claude API's Files and Skills endpoints are governed by the standard tier-based rate limits instead, described at https://platform.claude.com/docs/en/api/rate-limits. Size those two buckets from your organization's tier. Note too that the Agents, Sessions and Vaults limits are grouped by kind of operation, so your buckets should follow those groups.